**Questions about the later modules and the quizzes in "Claude with Google Cloud's Vertex AI"**

*Does this Claude Academy course teach RAG?*
Yes. RAG stands for Retrieval Augmented Generation, which is the name of one of its modules. Learners study strategies for chunking text and text embeddings, see the full RAG flow, and implement it. BM25 lexical search, a multi-index RAG pipeline, reranking results and contextual retrieval round out the module.

*How much of MCP is included?*
The Model Context Protocol module treats MCP clients and the implementation of a client. It shows how tools are defined with MCP and introduces the server inspector. Resources appear twice, once for defining them and once for accessing them, and prompts likewise have a lesson on defining them and one on using them in the client.

*Where are agents discussed?*
They are in the Agents and workflows module. Parallelization workflows, chaining workflows and routing workflows each have a lesson. The module then covers agents and tools, environment inspection, and a comparison of workflows and agents.

*How many quizzes are there?*
The course has 9. Every one of its eight modules ends with a quiz, including the three described above, and a final assessment quiz is the ninth. For a sense of length, the first quiz, on accessing Claude with the API, is listed at 5 minutes.

*What comes after the final assessment?*
The course lists a completion badge as its last item.